**To take a workspace off a federation rule in the Claude API, it's a DELETE with both the rule ID and the workspace ID in the URL, right?**

Correct. Remove Federation Rule Workspace, one of the Claude API's beta organization endpoints, takes both identifiers in the path:

```
DELETE /v1/organizations/federation_rules/{federation_rule_id}/workspaces/{workspace_id}
```

Here `{federation_rule_id}` identifies the rule and `{workspace_id}` identifies the workspace being removed from it. The call needs an OAuth access token with the `org:admin` scope, obtained from `ant auth login --scope org:admin` or from a workload identity federation rule. An Admin API key will not be accepted for this request.